**Q: We added Claude Tag to a channel that's been active for a long time. Does it only see messages from after it joined?**

No. In a public channel, Claude can see the channel's full history, and that includes messages posted before Claude was added. You can ask about an earlier discussion in that channel without pasting it in again. Claude can also use any tools connected to that channel.

The reach stops at other people's private spaces. From a public channel, Claude cannot read anyone else's private channels or DMs. If a decision was made in a colleague's DM and never appeared in the channel, Claude cannot read that conversation from the public channel.